**In Anthropic's example of an improved ticket-classification prompt, I assumed the category comes first and the justification is tacked on afterward. Is that how the response is laid out?**

The order is the reverse. In the improved example prompt on Anthropic's coding solutions page, the requested response begins with a `<classification_analysis>` section. There the model is told to quote the most relevant parts of the ticket, note how each category relates to it, give arguments for and against each category, and rank the top 3 most likely categories. The answer comes only after that analysis:

```
<classification>
<category>Your chosen category goes here</category>
<reasoning>A concise summary of your reasoning for choosing this category</reasoning>
</classification>
```

A short `<reasoning>` summary does follow the category inside that final block, but the detailed analysis precedes it.